Wingify, a plugin in the Claude marketplace for analyzing experimentation performance and managing testing campaigns, lists five reporting and lookup tools. Two begin with `fetch_`: `fetch_campaign_report_tool` and `fetch_campaign_daywise_data_report_tool`. Three begin with `get_`: `get_campaigns_overview_tool`, `get_campaign_variation_code_tool` and `get_account_details_tool`. Going by their names, they cover campaign reports, day-by-day campaign data, an overview of campaigns, the code of a campaign variation, and account details.